# Questions and answers: the sensitive-content check in Claude Tag

**What is the check?**
When Claude Tag uses a member's personal connectors (tools on their own claude.ai account) in a Slack channel, it checks a result for private or sensitive content before posting it directly. Anything flagged is held for the member to review.

**What does it look for?**
People-related examples include personal identifiers, protected-class information, medical and health information, compensation, HR and performance records, and personnel changes such as layoffs, offboarding, hiring and candidates. Business examples include customer, deal and other commercial information, privileged legal material, company strategy, unannounced plans and in-flight projects. Security examples are credentials, secret keys and security incidents.

**Can an organization add its own topics?**
Yes. In the Claude Tag admin settings, the **Personal connectors** tab has **Sensitive information requiring review**, which shows examples of what the check looks for. An Owner can enter more under **Additional topics**, such as "Board meeting notes are confidential". Claude holds results that touch an added topic.

**Does the check know who else is in the channel?**
It doesn't consider whether other people in the channel have the same access as the requester.

**Can a member rely on it alone?**
The check is a screen, not a guarantee. For sensitive topics, a member should answer Claude's permission prompt with **Allow with review**, which shows every result before it posts, and should use judgment about what they bring into a shared channel.

**Can an admin disable personal connectors in channels instead?**
There is no organization setting for that. To keep a service out of channels entirely, manage the connector itself in the organization's connector settings.